A real estate analytics service has a Claude Managed Agents (beta) agent compare hundreds of listings. The developer wants to catch the moment when the background job hands control back to the agent, and writes a handler for a hand-off message that never fires.

The job is a dynamic workflow run, multi-piece work that the agent starts in its session. After each run's `workflow_run.status_ended` event, the server gives the agent an ending notice, and the agent takes a turn on it. The notice is not an event on any stream, which explains the silent handler. The events of the agent's turn do appear, so the service should keep reading after `workflow_run.status_ended` and watch those.

One case differs. When a run ends because the session was archived or terminated, there is no notice and no agent turn. `session.status_terminated` follows instead, and the service should stop waiting when it arrives.